A conversation designer is scripting an automated phone line for caregivers who need to cancel a shift. Her first draft collects a name, a date and a reason, and she suspects that something is missing.

Victor Hunt, CEO of Zingage, addressed this in Anthropic's case study on his company, whose Claude-powered AI agents coordinate care for home care agencies. His point begins with who is on the line: "Caregivers calling out are often stressed, embarrassed, or dealing with a genuine emergency, and clients' family members are scared." From that he drew a requirement: "The AI has to meet people where they are emotionally, not just process a transaction." By Hunt's standard, a script that only records the cancellation covers the transaction and leaves out the caller's state of mind.